`OfAgentToolset20260401` puts the agent toolset, which includes tools such as web fetch and web search, into the `Tools` slice of a Claude Managed Agents agent in the Go SDK (beta). It stays in place when MCP tools are added. An `OfMCPToolset` element, which brings in the tools of a declared MCP server, can simply follow it as a separate element of the same slice.

```go
Tools: []anthropic.BetaAgentNewParamsToolUnion{
    {OfAgentToolset20260401: &anthropic.BetaManagedAgentsAgentToolset20260401Params{
        DefaultConfig: anthropic.BetaManagedAgentsAgentToolsetDefaultConfigParams{
            PermissionPolicy: anthropic.BetaManagedAgentsAgentToolsetDefaultConfigParamsPermissionPolicyUnion{
                OfAuto: &anthropic.BetaManagedAgentsAutoPolicyParam{},
            },
        },
    }},
    {OfMCPToolset: &anthropic.BetaManagedAgentsMCPToolsetParams{MCPServerName: "github"}},
},
```